**Q: Why does it matter if I skip the user profile field when hooking up a customer's bucket? It's their bucket either way.**

Skipping it can put the wrong data in that bucket. With Enterprise Frontier Safeguards (EFS) on Claude Platform, if you connect a customer's bucket without their user profile, other customers' data can end up in it. You also can't fix the omission afterward, because the profile can't be added later.

Set it at connection time. In the Claude Console, select **Use this storage destination exclusively for one of your customers** and choose their user profile. With the Admin API, include `user_profile_id` in the `POST /v1/organizations/external_storage` request.